The `enterprise_` code is the pairing code to use when setting up Claude Tag (Claude working in Slack channels, on Team and Enterprise plans) on Slack Enterprise Grid. It pairs the whole Grid with the Claude organization. When a Slack Org Owner or Org Admin sends `@Claude connect`, the reply includes it alongside a second code beginning `workspace_`, which pairs only the workspace the command was sent in. The Owner pastes the `enterprise_` one on the setup page.